**My test suite prints pages and pages of output. How much of it gets back to the model in the orchestration mode example, and do error messages make it in?**

Up to 8000 characters, and yes, stderr is included. The local bash handler in Anthropic's Python orchestration mode example for the Claude API joins stdout and stderr into one string, stdout first. It then keeps only the first `TOOL_RESULT_MAX_CHARS` (8000) characters, so that a runaway command can't flood the context window.

```python
output = (proc.stdout + proc.stderr).strip() or "(no output)"
if len(output) > TOOL_RESULT_MAX_CHARS:
    output = (
        output[:TOOL_RESULT_MAX_CHARS]
        + f"\n(truncated at {TOOL_RESULT_MAX_CHARS} chars)"
    )
```

A shortened result ends with "(truncated at 8000 chars)". A silent command comes back as "(no output)".